The lighting console software for a concert venue accepts only three named colors. Its developer once compelled every reply to be a function call, hoping that this would keep the arguments well formed. On Claude Opus 5.6 that request returns a 400 error, since the model rejects the forcing types `any` and `tool` of `tool_choice`.

The real goal is arguments that match the schema, and the Claude Messages API feature for that is strict tool use. Leave `tool_choice` at `auto`, which works on every model, and set `strict: true` on the tool definition:

```json
{
  "name": "set_light_color",
  "description": "Set the color of the stage lights",
  "strict": true,
  "input_schema": {
    "type": "object",
    "properties": {
      "color": {"type": "string", "enum": ["red", "amber", "blue"]}
    },
    "required": ["color"]
  }
}
```

Strictness concerns the inputs only. Under `auto`, Claude Opus 5.6 may still reply without calling a tool.